`tool_name` in a `tool_reference` block has to match a tool that the Claude API request defines. When a custom tool search, meaning a developer's own search tool, returns `{"type": "tool_reference", "tool_name": "my_tool"}`, the top-level `tools` parameter must include `my_tool`. That definition normally has `defer_loading: true`, which keeps it out of Claude's context until it is discovered:

```json
{
  "name": "my_tool",
  "description": "Full description here",
  "input_schema": { "type": "object" },
  "defer_loading": true
}
```